# Credentials and rates compared in Claude for Manufacturing

Users of the Claude for Manufacturing plugin type two kinds of sensitive value into chat. One is a credential, such as a NetSuite token or a Limble secret. The other is a commercial rate, such as a labor or burden rate. The plugin's `secret-config.md` file gives its skills different rules for each.

| | Credential | Rate |
|---|---|---|
| What it is | A token or secret the user pasted | The plant's answer to a question the `onboarding` skill asks |
| Accepted from chat? | Never | Yes, in `onboarding` step 10 or a step 10 update, unless already set in the environment |
| Where it belongs | Claude's connector settings or the environment | The plant's private rates page in its Claude account, or the environment |
| Restated? | Never, in any form | Once, in the approval draft |
| Name used instead | "the token you pasted" | "the rate you gave" |

For a credential, the ban covers quotation, code formatting, warnings and rotation instructions alike. A sentence that promises not to repeat a token, or that tells the user to revoke it, still leaks the token if the string is inside the sentence. The skill is told to say three things: the credential has touched the transcript and must be rotated, connector auth never happens in chat, and nothing was done with it.

A rate is meant to be stored. Step 10 asks for each one in plain language and first explains that the numbers go on the private rates page, never on the setup page a teammate may be shown. The typed rate goes into the approval draft and is written only after a yes. This profile route exists for commercial rates alone and is not open to credentials.